**Q: The Google Ads by Markifact plugin shows a "Verified" label. That means Anthropic confirmed who the developer is, correct?**

Correct. Verified is a developer tier in the Claude marketplace, and Verified plugins come from developers whose identity Anthropic has verified. Google Ads by Markifact, the plugin for creating, managing and reporting on Google Ads in Claude, has that Verified tier, and its developer is Markifact. The marketplace defines the label in terms of the developer's identity, so it tells you that Anthropic has verified who made the plugin.